bolta-checks is a skill included in the "Bolta for Social Media checks" plugin, which is listed in the Claude plugin marketplace on claude.com. It appears under the listing's "What's included" heading with the label Skill. The skill's description opens with its instruction to Claude: "Ask the user before any Bolta action that is public, approved, turned down or final." Those four categories set the range of Bolta actions for which Claude is told to ask first.